At a greeting-card shop, a Go job restores a stored Claude API request and appends one more message asking for a birthday theme. The debugger shows the extra message in the struct, but the verses come back as if it had never been added.

```go
param.SetJSON(b, &params)
params.Messages = append(params.Messages,
	anthropic.NewUserMessage(anthropic.NewTextBlock("Make it a birthday card."))) // not sent
```

The first line explains it. In the Anthropic Go SDK, `param.SetJSON` (v1.20.0 or later) attaches raw JSON to a parameter struct. For `MessageNewParams`, the SDK then sends that JSON in place of the struct's body fields, even when one of them has been changed. The bytes in `b` decide what the API receives, so the birthday message has to be part of the JSON that gets attached.